**Following one subagent and knowing when to stop**

Olu is debugging a slow research helper in a real estate analysis tool. He has the helper's thread id, and he wants to read its text as it is written and have his loop end cleanly afterward.

In Claude Managed Agents, the Python SDK (`anthropic>=0.118.0`, beta header `managed-agents-2026-04-01`) streams a child thread with `client.beta.sessions.threads.events.stream`. Passing `event_deltas=["agent.message"]` turns on live previews, and each `event_delta` event holds its text in `ev.delta.content.text`.

```python
with client.beta.sessions.threads.events.stream(
    thread_id,
    session_id=session.id,
    event_deltas=["agent.message"],
    betas=["managed-agents-2026-04-01"],
) as thread_stream:
    for ev in thread_stream:
        if ev.type == "event_delta":
            print(ev.delta.content.text, end="", flush=True)
        elif ev.type in ("session.thread_status_idle", "session.thread_status_terminated"):
            break
```

`session.thread_status_idle` is emitted when the child's turn finishes, and breaking on `session.thread_status_terminated` as well keeps the stream from staying open after termination. The printed deltas are a best-effort preview; the buffered `agent.message` that follows has the complete content.